Hermoso Creators & Affiliates, a plugin in the Claude marketplace, lets a brand find creators who post about the brand's niche. According to its listing, the creators appear in alphabetical order with their public counts, and no rating is attached to them. The brand can also keep a shortlist of creators.